While preparing a staff organization at a company that sells a Claude-powered design tool, an admin goes through the settings and is tempted to switch on everything that sounds protective, planning to revert anything unneeded later. The goal is to give employees the same safeguards that customers have.

One setting would defeat that goal. Enterprise Frontier Safeguards (EFS), in beta on Claude Platform, can be extended to an internal organization, the separate organization for a company's own staff. HIPAA readiness has to stay off there.

Turning on HIPAA readiness is permanent: once it's on, it can't be turned off. An organization with HIPAA readiness on can't get EFS. The admin's plan to try it and revert would not work, so HIPAA readiness should be left off for the internal organization from the start.